Microsoft Foundry (hosted on Azure) has a shorter model list for interleaved thinking, Claude's reasoning between tool calls, than Microsoft Foundry (hosted on Anthropic). Among models with available status in the Messages API, the Azure-hosted list leaves out Claude Fable 5.2, 5.1 and 5, Claude Mythos 5.2, 5.1 and 5, Claude Opus 5.6, Claude Opus 4.7, Claude Opus 4.6 and Claude Sonnet 4.6. All ten appear on the Anthropic-hosted list.